A legal technology developer notices that his drafting agent figures out how to handle an awkward file format, then has to work it out again in a later session. He wonders whether any company in his field has solved this kind of forgetting.

Harvey uses Claude Managed Agents to coordinate complex legal work such as long-form drafting and document creation. It also uses dreaming, the scheduled process that reviews agent sessions and memory stores and curates memories. With dreaming, Harvey's agents remember what they learned between sessions, including filetype workarounds and tool-specific patterns. Completion rates went up ~6x in Harvey's tests, as reported in Anthropic's May 19, 2026 announcement. That figure comes from Harvey's own testing. A developer wanting to try the same approach at that time had to request access, since dreaming was in research preview.